**`--append-system-prompt` in Claude Code Action v1.0**

`--append-system-prompt` is a CLI flag passed inside the `claude_args` input of Claude Code Action v1.0. It replaces the deprecated v0.x input `custom_instructions` and appends its text to the default prompt, which matches the v0 behavior. A similarly named flag, `--system-prompt`, behaves differently: it replaces the default prompt entirely.

```yaml
# v0.x
custom_instructions: "Follow our coding standards"

# v1.0
claude_args: |
  --append-system-prompt "Follow our coding standards"
```